The team behind a warehouse robotics dashboard keeps the explanation for each security sign-off in the comment saved with it in claude.ai. A new reviewer spots outdated wording in a colleague's comment and plans to clear the sign-off as a first step toward redoing it.

On the Security posture page, that step destroys the text. Clearing an attestation deletes its comment, whoever clears it, and the deletion cannot be undone. The same holds for an Owner.

The reviewer has **Can manage**, a setting in the **Security posture** row of a custom role. It lets a member replace and delete comments, including comments that other members saved. Replacing the colleague's comment is therefore within the reviewer's access.

Administrators should read the setting with that reach in mind: it covers everyone's comments. For a member who only needs to read them, **Can view** displays the same comments.